A usage report is what Claude Desktop sends to Anthropic when usage analytics is turned on in a third-party (Desktop 3P) deployment. The app sends its counts every few minutes while it is in use, and again when it quits. Anthropic stores the counts for the organization and ties each report to the Claude account of the user. Usage analytics is off by default.